**Worked example: a consultant drafts a market note with Euromonitor Passport in Claude**

Suppose a consultant needs a short note on one industry in one country and plans to use the Euromonitor Passport connector for Claude.

Before asking anything, she checks the requirements. Her Euromonitor Passport subscription must be active and must cover the industry and the geography she wants to query. If her firm's policies call for it, the Claude workspace administrator also has to approve enabling the connector.

Her first questions are quantitative, written as plain sentences. She asks for a historical series on the industry in that country, and then for forward-looking figures. The connector retrieves both kinds of figure, along with data points and statistics, across the industries and geographies in her subscription. A country outside her subscription falls outside that scope.

Her note also needs explanation, so she turns to qualitative questions. She asks what the growth drivers are, which trends are emerging, and what the competitive context looks like. For these, the connector draws on Passport's narrative research and the expert analysis within it.

She then drafts the note in Claude. This sequence matches what the Euromonitor Passport listing claims for the connector: that research, analysis, and drafting all happen in one place, that less time goes to finding and validating data, and that users get from question to decision faster. Those benefits are the listing's claims.